A client-side prune is application code that shrinks earlier content in a conversation. In Anthropic's issue-triage test, it replaced each search result of over 2,000 characters with a one-line extract at every task boundary. Do not use it on models with preserved thinking, which include Claude Haiku 5.5, Claude Sonnet 5.5, Claude Opus 5.5 and Claude Fable 5.2. On these models, an edit to an earlier turn, such as a tool result, makes the thinking blocks after it invalid, and the Claude API request can get a 400 error.